Claude Science, Anthropic's research application, ships with domain capabilities across genomics, single cell, proteomics, structural biology and cheminformatics. Anthropic's Claude Science product guide ends that list with "and more," so the five named fields are not the complete set. The guide's product matrix names four groups as the application's primary users: computational biologists, bioinformaticians, research scientists and PIs (principal investigators).